The Greenhouse MCP server is the official connector between Claude and a Greenhouse recruiting workspace, and one of its capability areas is offers and approvals. Its Claude marketplace listing names three things Claude can do there: create and update offers, run approval flows, and manage approver groups. Users request these actions from Claude in plain language.